**Q: My hiring-screener results show a dash for a candidate on one criterion. That's basically a fail on that item, isn't it?**

A: No. In the rubric for the hiring-screener skill in Anthropic's Small Business plugin, a dash (—) means the criterion cannot be assessed from what was submitted, and the skill states plainly that "The dash is not a zero." A zero on its 0-to-3 scale means the thing is absent or the evidence points the other way. A dash routes the candidate to the "cannot assess" band and generates a question for them, not a rejection.